**Looking at history in a neighboring repository**

Tomás maintains a mobile app and keeps the design team's component library cloned next to it. He often has Claude Code read that library's git history to find when a button style changed. Those lookups only read, yet each one now asks him first. He listed the folder under `additionalDirectories` in his settings, and the prompts continued.

Claude Code 2.1.325 (November 13, 2026) changed read-only git commands to ask first in any repository that is neither the project's own nor one the user has trusted. The way to run them without prompts is to name the repository with the `--add-dir` flag when starting Claude Code. The `additionalDirectories` setting does not remove these prompts, which is why Tomás's attempt made no difference.